**A task went to an agent you never listed**

You listed two subagents for an agent in Claude Managed Agents (beta), yet it delegated to an agent that was not on the list. The default allows this: the agent can still define unsaved, inline agents as it delegates until you turn them off. Workflows have the same default, and a workflow writes the system prompt for every inline agent it defines. With the `multiagent_20261001` type (unavailable on Amazon Bedrock), `subagents.inline_agents` governs delegation and `workflows.inline_agents` governs workflows.